**Declaring old and new computer use versions together**

*While I migrate, can I send both computer tool versions in one Claude API request as a fallback? Also, I've got a custom tool of my own called `computer`.*

Neither combination is allowed. A `computer_toolset_20260801` entry can't be declared in the same request as a `computer_20251124` entry, which is an earlier version of the computer use tool. It also can't share a request with another tool named `computer`, so your custom tool needs a different name in any request that includes the toolset.

The restriction is per request, so choose one computer use version for each call. A custom tool that merely shares a name with one of the toolset's member actions is a different case: that's permitted, and `"toolset_name": "computer"` marks which blocks are computer actions.